An investment-research dashboard uses a small model to gather material on companies. Its builder is deciding which agent should check the findings and write the final memo, and when a second copy of the big model is justified.

The lead/worker pattern in Claude Managed Agents (beta) assigns verification and final synthesis to the lead, for example on `claude-opus-5-6`, while a worker on `claude-haiku-5-5` reads. The large model's tokens go to planning, checking and synthesis.

The lead's roster of delegates can also include `{"type": "self"}`, a copy with the same model, system prompt and tools that cannot delegate further. That copy is reserved for a sub-analysis needing the lead's full capability. The builder ends the lead's `system` prompt with this sentence: "Keep verification and the final synthesis for yourself; spawn a copy of yourself only for a sub-analysis that needs your full capability."